Prompts in a recipe-generation app have grown long, and the developer wants to know which of the team's keys sends the most input that misses the cache. So far that has meant pulling every row and sorting it in a spreadsheet.

The Usage and Cost Analytics API (beta) can do the ranking. Its usage endpoint, `GET /v1/organizations/analytics/usage`, returns token counts by type, and `order_by` picks the metric: `total_tokens` (the default), `output_tokens`, `uncached_input_tokens`, `requests`, or `time`. Metric rankings put the largest row first unless `order=asc` is set.

```python
client = anthropic.Anthropic()

rows = client.beta.organization.analytics.usage.list(
    starting_at="2026-09-01T00:00:00Z",
    ending_at="2026-10-01T00:00:00Z",
    group_by=["api_key_id"],
    order_by="uncached_input_tokens",
)
```

The Python SDK adds the `anthropic-beta: analytics-usage-cost-2026-08-24` and `anthropic-version` headers. The `api_key_id` dimension applies only to Claude Console organizations, which authenticate with a Console Admin API key or another Admin API credential.